"Aren't these all checking the same thing?" asks a new hire trimming the access settings of a comic-book cataloguing service on Google Kubernetes Engine (GKE). Four checks look redundant, and they plan to delete a few.

They are looking at an Anthropic federation rule, the Workload Identity Federation (WIF) resource that filters which Google identity tokens can become Claude API access tokens. Each of the four controls has its own job:

- `claims.sub` pins the service account's stable numeric ID, written in full.
- `claims.email` pins the account's readable address, which must match along with the ID.
- `audience` makes the rule reject tokens issued for other consumers; it holds the exact value requested from the metadata server.
- A `condition` such as `claims.google.compute_engine.project_id == "my-project"` limits the rule to one project's nodes. It applies on GKE, for tokens requested with `format=full`.

Deleting any one of them removes that particular check.